The cloudflared logs are the first diagnostic stop when an MCP tunnel on Claude Platform (a research preview feature) won't connect. cloudflared is the component of the tunnel stack that holds the outbound connection to the tunnel edge, so a failure at that layer shows up in its output. Two causes are common. One is a bad `TUNNEL_TOKEN`: missing, expired, or copied incorrectly. The other is a firewall that blocks outbound TCP/UDP on port 7844 to the tunnel edge.